**Q: I extract recipe ingredients into a fixed schema. Since Claude Fable 5.2 won't take a forced tool call, what guarantees the JSON matches my schema?**

Structured outputs do, in either of two forms. One is strict tool use: keep `tool_choice: {"type": "auto"}` and set `strict: true`. The other is JSON outputs. Both give you schema-valid JSON from Claude Fable 5.2 without forcing a tool.

Check one thing about your organization first. Where customer-managed encryption keys are in use, structured outputs aren't available for Claude Fable 5.2 or Claude Mythos 5.2, and that rules out strict tool use and JSON outputs alike. In that case, omit `strict` from the request and have your own code validate the tool input against the ingredient schema.